**Why a hijacked agent can do real damage**

Filling out a form, downloading a file and visiting a malicious URL are all things an attacker could trick an agent into doing once that agent can click, type and navigate. Greater capability and wider deployment make this threat correspondingly more serious. The threat is prompt injection, in which hostile instructions are planted in content the agent reads. In its May 13, 2026 article "Best practices for computer and browser use with Claude," Anthropic says no production deployment should go without robust defenses against it.